**Exact Go types for the text payload of a Managed Agents custom tool result?**

Two types are involved. In the Anthropic Go SDK's beta Claude Managed Agents API, the `Content` field of `BetaManagedAgentsUserCustomToolResultEventParams` is a slice whose elements are `anthropic.BetaManagedAgentsUserCustomToolResultEventParamsContentUnion`. Each element is a union, a struct in which you set the variant you want, and text uses `OfText` with a pointer to `anthropic.BetaManagedAgentsTextBlockParam`:

```go
Content: []anthropic.BetaManagedAgentsUserCustomToolResultEventParamsContentUnion{{
    OfText: &anthropic.BetaManagedAgentsTextBlockParam{Text: "All 42 tests passed."},
}},
```

The doubled braces are the slice literal and its single element. Your tool's output goes in `Text`. Send it only for a call whose `evaluated_permission` permits it: an `ask` is confirmed before the tool runs, and a `deny` is neither run nor answered.